Imagine a team that runs real sessions on self-hosted Claude Managed Agents in Kubernetes with `publicInternet` sandboxes and later tightens access to `gateway`. Its existing sandboxes stop working, and their `/workspace` files are lost when the sandboxes are replaced. Any move into or out of `closed` or `gateway` has this effect. Avoid it by deciding `egress.mode` in `cma-values.yaml` ahead of the first real session.